A travel-planning startup serves its itinerary assistant through more than one cloud. The developers want long chats summarized without pausing, and they need to know where that works and how to switch it on.

Background compaction fits: Claude writes the summary while the chat continues on its full history. It is a beta on select models, activated by the beta header `compact-2026-09-04`. With the Python SDK, the value goes on the beta Messages call:

```python
client.beta.messages.create(
    model="claude-opus-5-6",
    max_tokens=16000,
    betas=["compact-2026-09-04"],
    messages=history.copy(),
    compaction={"type": "summarize"},
)
```

Beta availability covers the Claude API, Amazon Bedrock, Claude Platform on AWS, Claude Models on Google Cloud (Google managed) and Microsoft Foundry. Amazon Bedrock's `bedrock-runtime` works a little differently: there the feature is reached through the InvokeModel API, and the beta is sent in the request body. Model lists vary by platform, so the team should check its model on each one.